# Design note: who controls Claude's thinking in our two components

Our product has a request path built on the Messages API and a research agent built on Claude Managed Agents. Thinking is configured differently in each, and this note records why.

**Request path.** This component runs on Claude Platform on AWS and uses extended thinking, in which we send `thinking.type: "enabled"` with our own `budget_tokens`. Claude Opus 4.5 and Claude Haiku 4.5 both have the feature available on that platform. The same holds on Amazon Bedrock (bedrock-runtime), on both the Anthropic managed and Google managed forms of Claude Models on Google Cloud, and on Microsoft Foundry hosted on Anthropic. Claude Opus 4.6 and Claude Sonnet 4.6 are marked deprecated for extended thinking on all of those, so we will not build new budget logic on them.

**Research agent.** Managed Agents does not offer a developer-set budget, so the budget configuration is not shared with this component. Effort on the agent's model is the setting to use instead. The thinking mode follows from the model we select:

| Agent's model | Thinking in Managed Agents |
| --- | --- |
| A Claude 4.5 model | Manual thinking, turned on by Managed Agents, with a fixed budget we cannot change |
| A model newer than Claude 4.5 | Adaptive thinking |

**Consequence.** A Claude 4.5 model thinks against a budget in both components, but we choose the number only on the Messages API. Moving the agent to a newer model changes it from a fixed manual budget to adaptive thinking, and we will rerun our evaluations when that happens.